Model preference hints in MCP sampling are substring-matched. Sampling is the feature through which an MCP server asks the host to make an LLM call, and it requires client support. Because a hint is matched as a substring, it need not spell out a full model name: `"claude-3-5"` matches any Claude 3.5 variant. The `build-mcp-server` skill in the `mcp-server-dev` plugin gives this example in its server-capabilities reference.